**One request, two channels, two outcomes**

Marcus, a newly hired engineer, asks Claude in a general Slack channel to look into a failing deploy test and gets little back. A teammate types the same words in `#platform-eng` and Claude digs into the repository. Marcus suspects his account lacks a permission.

His account isn't the cause. What Claude Tag can reach in a channel comes from the connectors, repositories, and plugins an admin applies to that channel, to its workspace, or to all of Slack, either directly or through a bundle. An admin configures this once, and everyone in that scope can use it immediately. Anyone in the channel gets the same capability, whoever asks.

Marcus gets the same reach as his teammate by asking in `#platform-eng`. If the general channel needs that access too, an admin has to apply it there or at a wider scope.